Zoom Video SDK BYOS (Bring Your Own Storage) puts cloud recording files in your own Amazon S3 bucket, and several of its security best practices concern that AWS side. The BYOS guide in the partner-built Zoom plugin of Anthropic's knowledge-work-plugins repository recommends enabling S3 encryption, using either SSE-S3 or SSE-KMS. It also recommends enabling bucket versioning for recovery and auditing IAM roles regularly for least privilege.